If your browser automation library already gives each page an identifier, you can pass that string to Claude as the tab's name in the Claude API's browser use tool (`browser_toolset_20260801`). Numbering tabs yourself is equally acceptable. Any choice works provided it is a non-empty string that stays the same for that tab, and provided you do not recycle one that an earlier result still shows as an open tab. This application-assigned value is the `tab_id`.